**`/v1/organizations/workspaces`**

`/v1/organizations/workspaces` is the collection path for Workspaces in the beta organization API on the Claude platform. It serves two operations, and the HTTP method decides which one runs. A `GET` request to it is List Workspaces, and a `POST` request to it is Create Workspace. Neither call has a `{workspace_id}` in its path.

```
GET  /v1/organizations/workspaces
POST /v1/organizations/workspaces
```